# Decision guide: where to take an unsolved Claude Desktop Code tab problem

The Code tab is Claude Code inside the Claude Desktop app. When its troubleshooting steps leave a problem unsolved, two destinations are available: Claude support and the Claude Code issue tracker on GitHub. One question helps you choose between them: does the same problem also reproduce in the standalone `claude` CLI, the version of Claude Code that runs in a terminal?

| Situation | Where to go |
|---|---|
| You are still stuck after troubleshooting the desktop app | Help → Get Support in the desktop app |
| You prefer to reach support without going through the app's menu | The Claude support center at https://support.claude.com/ |
| The problem also reproduces in the standalone `claude` CLI | GitHub Issues at https://github.com/anthropics/claude-code/issues, where you can search existing issues or file a bug |

Trying the failing task in the CLI is therefore a useful step before choosing, since GitHub Issues is meant for problems that occur there as well.

Relevant logs belong in the report whichever destination you pick. Claude Desktop can save its logs as a zip file: open **Help > Troubleshooting** and choose the item whose name starts with **Show Logs**. Choosing a public issue adds a precaution. The logs can include file paths and other details from your environment, so read any excerpt before you post it publicly.